On Claude 4.5 and earlier models that aren't retired on the platform in use, a developer can control the opening of a response, perhaps to skip a preamble or to begin in a fixed format. The method is to write an `assistant` message by hand and make it the final entry in `messages`. Position matters, because a hand-written `assistant` message earlier in the list doesn't count. The Claude Messages API term for that final message is a prefill.